For learning or onboarding, the claude-automation-recommender skill suggests the official Claude Code plugin that gives educational insights about code choices, which is explanatory-output-style. Interactive learning is covered by a second official plugin that requests contributions at decision points, named learning-output-style. The skill's plugins reference groups the pair under its Learning & Guidance heading.